**Comment refusals on Security posture: intended behavior**

A comment refusal is what happens when the Security posture page in claude.ai declines to save an attestation and displays a message about that attestation's comment. The page does this on purpose. Saving might delete a comment that is hidden from the person saving, and the refusal keeps that comment from being lost. Not every blocked save belongs to this group. The page can turn down a save for causes that have nothing to do with comments, and those cases come with different messages.